**Permission policies on Managed Agents custom tools**

*As far as I remember, custom tools in Claude Managed Agents have no permission policy field in the Python SDK. Is that still true?*

That stopped being true with version 2.19.0 of the Anthropic Python SDK, dated 2026-12-09. In that release Managed Agents gained `permission_policy` on custom tools. The release brought a second Managed Agents field as well: `async_tools`, which was added on both sessions and deployments as part of the new async tools support. Keep the placement straight, because the two fields live on different objects. `permission_policy` belongs to a custom tool, while `async_tools` belongs to a session or a deployment.